**What is PwC, and does it have a formal relationship with Anthropic?**

PricewaterhouseCoopers, usually shortened to PwC, is a global professional services firm. It provides audit, tax and consulting services to businesses and organizations worldwide. As for the relationship, Anthropic's customer Q&A titled "How PwC trained 400 consultants on Claude Code in a single session" said that PwC and Anthropic had recently announced an expanded alliance. The Q&A described that alliance as covering two areas, PwC's work for clients and the firm itself. The interview was with PwC partner Ussama Baggili, who discussed how the firm uses Claude Code.